Mónica Martin coordinates a small choir's summer tour and already talks to Claude about programmes and budgets. She wants the same assistant to look over the travel side too: which flight the sopranos are on, which hotel comes after the second concert, whether the boat excursion is still listed.

Tineo, a travel-planning service, is listed as a plugin in the Claude marketplace, and its page has an "Add to Claude" button. Once Tineo is connected, she can use Claude to review trips, flights, hotels and activities, and to add or update itinerary details. She needs a Tineo account first. Anything Claude changes lands in her Tineo itinerary only; it does not book, cancel or alter reservations with airlines or hotels, and it does not charge her card.